A missing Claude button in desktop Outlook just after installation calls for a restart of Outlook, because the Claude for Outlook add-in does not always show up immediately. Once the button is visible on an opened or selected email, selecting it leads to signing in with a Claude account. The installation itself comes first and takes place on Microsoft AppSource, where the "Get it now" option on the Claude for Outlook listing installs the add-in.